Grace built an MCP server whose booking tool pauses to ask the user to confirm a date. When she load-tests it through mcpdo, the server's logs show each of those questions being cancelled, and she never gets a chance to reply.

Such a mid-call question is an elicitation, and `mcpdo tools/call --load` cancels elicitations. No call can be answered in the middle of a load run, so a server that elicits during one sees each request cancelled.

To keep the server from asking, Grace opens the mcpdo connection with `connect --elicit off`, then starts the load run with `tools/call --load` on that connection. The option belongs to the `connect` command, so it is chosen when the connection is made and not among the load flags.